**The release we're rolling back to has grants. How do I get our agents' MCP credentials right again on self-hosted Claude Managed Agents?**

Set `agent_identity.wag`, the setting for workload authorization grants (WAG, in beta). Then replace each missing or changed `wag` vault credential through the normal steps for giving an agent access. With the `ant` CLI, adding one looks like this:

```bash
ant beta:vaults:credentials create \
  --vault-id vlt_011CZkZDLs7fYzm3hXhGLUvx \
  --display-name Tickets \
  --beta managed-agents-2026-04-01,self-hosted-2026-12-01 \
  --auth '{type: wag, mcp_server_url: "https://mcp.example.com/tickets", scope: "tickets:read"}'
```

Check the response for the scope or tenant that you sent. Those steps also cover declaring the MCP server on the agent and having the authorization server allow it. Keep credential and authorization server hosts out of the `mcp` lists and `CMA_MCP__ALLOWED_HOSTNAMES` until recovery is finished.